An agent for a robotics club's firmware project was deliberately set up with no web access and a chosen permission policy. One evening its event stream shows a web search. The only recent change was a helper script that rebuilds the conversation's tool list from bare entries, with nothing but type and name.

This is a security pitfall of `sessions.update()` in Claude Managed Agents. The `tools` array fully replaces the old one. An array that fails to keep the toolset's `default_config` and `configs`, and each custom tool's `permission_policy`, resets the policy to `always_allow` and turns the web tools back on.

The script should `GET` the `idle` session, edit its existing entries and `POST` them back, so that the toolset entry stays whole, as in this Python example:

```python
{
    "type": "agent_toolset_20260401",
    "default_config": {"permission_policy": {"type": "auto"}},
    "configs": [
        {"name": "web_fetch", "enabled": False},
        {"name": "web_search", "enabled": False},
    ],
}
```